**Q: Do I have to write my own prompts for forecasts and pipeline reviews in Claude, or is there something prebuilt for sellers? Our process is a bit unusual, if that matters.**

The Sales plugin for Claude is the prebuilt option. It adds ready-made skills, each one a saved set of instructions for a single task, in four areas: call prep, call summaries, pipeline reviews and forecasts. After adding the plugin, you run a skill in any chat by typing `/` and its name, for example `/call-prep`. An unusual process isn't a barrier, because you can customize the plugin so that its skills follow the way your team works.